During a dry run at a moving company, a tester captures the signed message that a crew-scheduling agent's deployment sent to get access, submits it a second time, and receives another token. The server had only looked at the signature.

That message is a workload authorization grant, a JWT that a self-hosted Claude Managed Agents deployment signs and trades for an access token. A valid signature is just one of the checks that the OAuth authorization server makes. Three claims matter here:

- `jti` must be new, which rejects the tester's second submission.
- `exp` must not have passed.
- `aud` must hold the authorization server's own issuer URL.

The server makes these checks on each request, not once per agent, alongside the `typ`, agent, `resource`, and `scope` checks. If it can't make one of them, it shouldn't accept grants, and the operator first asks their Anthropic account team.